"If it isn't in the types, do we have to drop the library?" The question comes from an engineer on a stock-photo captioning service who needs a part of the Claude API that the documentation does not describe. The library can stay. The Anthropic Python SDK is typed for convenient access to the documented API, but it can still reach undocumented endpoints, parameters, and response properties.

Each case has its own route:

* **Endpoints:** call HTTP verbs on the client, such as `client.get` and `client.post`. Client options like retries still apply.
* **Request parameters:** send them with `extra_query`, `extra_body`, or `extra_headers`. These override documented parameters of the same name, so for security reasons use them only with trusted input data.
* **Response properties:** read an extra field as an attribute, such as `response.unknown_prop`, or get all extra fields as a dict with `response.model_extra`.